A tlog-tiles library with support for ECDSA note keys is the building block for a custom verifier of the Access Transparency transparency log (beta). C2SP tlog-tiles is the open specification the log follows, serving signed checkpoints plus tiles of hashes and entries. If you need your own implementation in place of `axt-verify`, use such a library and follow Anthropic's verification checklist, which runs from fetching the verifier key set through saving the verified checkpoint.